**A gRPC collector won't work with Office agents**

Because Claude's Microsoft Office add-in runs inside an Office WebView, it can't deliver telemetry over gRPC. A Claude Enterprise (OAuth) organization that tries to use gRPC has it rejected at configuration time, and direct-provider deployments (Amazon Bedrock, Google Vertex AI, or a gateway) have no gRPC support either. The custom OpenTelemetry collector for Office agents must therefore accept traces at `{your_url}/v1/traces`, where `{your_url}` is the organization's endpoint, using OTLP/HTTP.